**Competitor Shop Tracker for Etsy: An Overview**

Competitor Shop Tracker for Etsy is a plugin in the Claude marketplace for Etsy sellers who want to keep track of competitor shops. Its marketplace page describes four things a seller can do with it. The seller can save shops to follow, see those shops' public sales, reviews and listing counts, look at their most viewed listings, and find tags that the seller's own listing does not use yet.

The plugin has two kinds of parts. The first is a connector, a link to an outside service. The included connector is Makebox, and it connects to mcp.makebox.ai. The second kind is a set of skills, each of which is a named task with a description of when it should be used. There are six of them:

- compare-etsy-shops
- compare-prices
- find-tag-gaps
- follow-competitor-shops
- study-one-listing
- top-shops-in-category

Of the six, follow-competitor-shops is the one that handles the saved shops. It has three jobs. It saves Etsy shops so that they can be followed, it shows the followed shops together with their latest public figures, and it stops following a shop. The skill is meant for moments when a seller wants to track, monitor or watch a competitor shop. A seller who names a rival shop and asks to keep watching it is making the kind of request that follow-competitor-shops covers, and so is a seller who later wants that shop dropped from the followed set.